**Planning workspaces with the Claude prompt cache in mind**

How an organization divides its Claude traffic decides how often a cached prefix gets reread. Prompt caching charges a premium to write an entry and a discount to read it, so fragmentation has a direct cost.

**The scope rule.** Organizations never share entries with each other. Inside one organization, the platform determines the unit:

| Platform | Cache isolated per |
|---|---|
| Claude API | workspace |
| Claude Platform on AWS | workspace |
| Microsoft Foundry | workspace |
| Amazon Bedrock | organization |
| Google Cloud | organization |

**A scenario.** A retailer's three regional teams use one shared system prompt on the Claude API, each from its own workspace, with `{"type": "ephemeral", "ttl": "1h"}` to bridge quiet stretches in bursty traffic. During a slow hour each team sends two requests, on a model whose reads cost about 0.1× base input.

Split three ways, each workspace pays one 2× write and one read, which is 2.1× against 2× uncached. All three lose, because the 1-hour TTL needs at least three requests to come out ahead (2.2× against 3×); the 5-minute TTL needs only two (1.35× against 2×). Pooled in a single workspace, the six requests cost one write and five reads, 2.5× against 6×. On models with cheaper reads the break-evens move proportionally.

A reviewer who saw only the poor hit rate might start rewriting a prompt that has no flaw. Checking how traffic maps to workspaces comes first.

**If part of the traffic runs on Amazon Bedrock.** Model minimums for a cacheable prefix apply on every platform where the model is available, but Anthropic's docs point Bedrock users to AWS's prompt caching documentation for per-model minimums, failure behavior and usage-field names.